The vendor-agreement-review skill, part of Anthropic's commercial-legal plugin, rates each deviation from the team playbook on two separate four-level scales, one for legal risk and one for business friction. Both appear in the template that Claude is told to fill in for every finding:

```markdown
**Legal risk:** 🔴 Critical | 🟠 High | 🟡 Medium | 🟢 Low
**Business friction:** 🔴 Blocks deals | 🟠 Slows deals | 🟡 Confuses customers | 🟢 Invisible
```